New hires at a veterinary clinic software company learn best from real examples, so a developer there wants to collect full conversations from senior engineers' Claude Code and Cowork sessions into an onboarding library. Her first idea is to turn on prompt capture in the telemetry pipeline.

That pipeline, OpenTelemetry logging, can capture prompts and responses. For retrieving the content of Cowork and Claude Code sessions, however, Anthropic recommends the Compliance API, which returns retained transcripts one session at a time.

The session endpoints under `/v1/compliance/*` serve Claude Enterprise data only and need a Compliance Access Key with the relevant scope. Local sessions on users' machines are captured while those users are signed in with their Claude Enterprise account. Cowork sessions started on claude.ai web or mobile come from the remote session endpoints. Every request carries the key in `x-api-key` and an `anthropic-version` header.